**Can I modify a user's collaboration devices or meeting templates through the Zoom Users API, or just look at them?**

Only reading is listed. The Zoom plugin's Users API reference in Anthropic's knowledge-work-plugins repository shows four read-only GET endpoints for these resources:

```
GET /users/{userId}/collaboration_devices
GET /users/{userId}/collaboration_devices/{collaborationDeviceId}
GET /users/{userId}/meeting_summary_templates
GET /users/{userId}/meeting_templates/{meetingTemplateId}
```

The first lists a user's collaboration devices and the second gets the detail of one device. The third gets meeting summary templates, and the fourth gets the detail of a meeting template by its ID. No POST, PUT, PATCH or DELETE appears for any of these four paths in that inventory.